The full and lite reports of `/claude-api hillclimb`, the workflow for improving a Claude app against an eval, treat artifacts differently. Artifacts here are items such as input PDFs, screenshots and generated HTML. The full viewer renders them in its Transcripts tab through prebuilt slots, and the eval runner's only job is to fill those slots. The lite report renders no artifacts at all. It links each trace file and leaves the referenced files to be opened directly.